**How `/code-review ultra` interprets its argument**

The text after `/code-review ultra`, the Claude Code command for the research preview cloud review called ultrareview, becomes a note (a description Claude relates the findings to) under two conditions: it contains more than one word, and it isn't a branch name or pull request reference. One word on its own is always read as a branch name or PR reference. A misspelled branch name therefore doesn't launch a review with a note. Claude Code shows an error that suggests the closest branch name.